**Q: I've got a Claude Code plugin full of shell-script hooks. Has Anthropic written anything on converting them to the kind where a model does the checking?**

Yes. The plugin-dev toolkit in the GitHub repository anthropics/claude-plugins-official includes a hook-development skill, and that skill has a migration reference at `plugins/plugin-dev/skills/hook-development/references/migration.md`. Its title is "Migrating from Basic to Advanced Hooks". It shows how to move from basic command hooks, which run a shell command or script, to advanced prompt-based hooks, in which an LLM evaluates criteria written in natural language. The stated goal is better maintainability and flexibility. The guide works through before-and-after examples for Bash command validation and file write validation, and it also covers the cases where command hooks are worth keeping.